**How to keep a Chart.js dashboard responsive when filters change**

These steps follow the chart and DOM performance advice in the build-dashboard skill, which ships in the data plugin of Anthropic's knowledge-work-plugins repository. The skill's `/build-dashboard` command creates an interactive HTML dashboard with charts, filters and tables in one file that opens in a browser. The DOM here means the page's tree of elements.

1. **Count the charts.** If the dashboard has many charts, turn animations off. The setting goes in the Chart.js options:

   ```javascript
   animation: false
   ```

   The skill ties this advice to dashboards with many charts.

2. **Change the update call for filters.** When a chart update is triggered by a filter, call `Chart.update('none')`. The skill names this as the replacement for a plain `Chart.update()` in that situation.

3. **Coordinate updates across charts.** For coordinated chart updates, the skill recommends `requestAnimationFrame`.

4. **Touch only what changed.** A filter change should not rebuild the entire DOM. Update the elements whose content changed and leave the others in place.

The skill sorts these recommendations under two headings. Disabling animations and using `Chart.update('none')` are listed as chart performance guidelines. Using `requestAnimationFrame` and limiting a filter change to the changed elements are listed as DOM performance guidelines.